An IT administrator approved logging of full API requests and responses from Claude Code last quarter. A teammate now asks to log tool arguments and tool output too, arguing that the earlier approval covers them. In Code Mode, that argument doesn't hold, so the two new settings need their own review, separate from `OTEL_LOG_RAW_API_BODIES`.

`OTEL_LOG_TOOL_DETAILS=1` adds tool input arguments and parameters to Claude Code's OpenTelemetry data. `OTEL_LOG_TOOL_CONTENT=1` adds tool content to trace spans through a `tool.output` span event. With either one set in Code Mode, the telemetry backend can receive output that code read but didn't return to Claude, which the raw Messages API bodies can lack. Both settings are off by default. If the administrator enables them, the backend can be configured to filter or redact these attributes as needed.